**My MCP server is in the middle of handling a client's request and needs a model generation. How does that ask travel, and where does the answer come back?**

In Model Context Protocol (MCP) version `2026-07-28`, this uses Sampling and takes two steps:

1. While processing the client request, the server sends an `InputRequiredResult`. Its `inputRequests` contains a `sampling/createMessage` request.
2. The client retries the request, and the sampling result arrives inside `inputResponses` on that retried request.

Your server therefore reads the generation from the retried request. Sampling is deprecated as of this protocol version, so new implementations SHOULD NOT adopt it, and existing ones SHOULD migrate to integrating directly with LLM provider APIs.